**Q: I want to switch a Claude Code plugin off for now, but I might need it again. Is uninstalling my only option?**

No, you can disable it, which stops the plugin and leaves it installed. There are two ways to do that. Inside a Claude Code session, use this command:

```
/plugin
```

From your shell, the command for disabling a plugin is:

```
claude plugin disable
```

Disabling is useful because an enabled plugin takes part in every session: its MCP servers run alongside the session, its hooks fire at their events, and the names and descriptions of components Claude can invoke on its own occupy context. The **Not used recently** group on the **Installed** tab of `/plugin` lists candidates to turn off.